ToolUniverse, a desktop extension for the Claude Desktop App, supports a variant-to-gene-to-pathway workflow in human genetics. The steps are searching the GWAS Catalog (genome-wide association studies) for disease-associated variants, mapping SNPs to genes with Ensembl and NCBI databases, retrieving functional annotations from Gene Ontology, analyzing tissue-specific expression with GTEx data, and identifying pathways with KEGG and Reactome. A sample prompt for Claude:

```
From GWAS hits for type 2 diabetes, map variants to candidate genes, summarize functional annotations and tissue expression, and return enriched pathways with supporting references and links to primary sources.
```